A board member of a small health charity has been asked to propose one simple rule for how staff should use AI, whether they are writing funding applications or studying what their community asks for. She wants something short enough for everyone to remember.

One such rule comes from David-Alexandre Jost, Chief Technology and Innovations Officer of the Epilepsy Foundation, a US nonprofit serving people with epilepsy. In a Q&A, Anthropic asked him which principle he keeps returning to across grants, analysis and everything he is rolling out. His answer: "Ground it in what you can stand behind, and keep humans in the loop."

The Foundation's practice shows both halves. Its Claude-powered assistant, Sage, answers only from medically reviewed content. Jost said nothing is published on epilepsy.com until the editorial board and marketing team approve it.